Moving an advisor setup from the Messages API to Claude Managed Agents changes where the guiding model is declared. A Messages API request lists it among `tools`, whereas a Managed Agents session gets it from the agent's own configuration. The effect is that the session's primary thread can ask the chosen model for guidance mid-turn. This beta capability is switched on inside the agent's `multiagent` block by the `advisor` setting:

```
"advisor": {"type": "enabled", "model": ...}
```